`/schedule` is the Claude Code command a user runs to set up a routine. Routines are the feature that, in the words of the Code with Claude session abstract on proactive agent workflows, turn Claude Code into a proactive teammate that reads a repo and opens a pull request. That abstract promises to show one routine built end to end and says attendees will leave "one /schedule command away" from their first.

```
/schedule
```